**Deciding whether a service belongs behind the tunnel**

Ask two questions about a service before mapping it in a Claude Enterprise MCP tunnel. Is it an MCP server that requires OAuth? If not, is it the authorization server that such an MCP server needs for sign-in? A service that gets "no" on both should stay out. Consider the reach as well: Claude and any process with access to the proxy can get to each path on the mapped host and port. The configuration entry that grants this reach is the route.